**Q: Is "produce a good report" enough of a rubric for an outcome in Claude Managed Agents?**

It's too vague. An outcome is the Claude Managed Agents kickoff in which the harness grades a deliverable and iterates against your rubric, so the criteria need to be explicit and independently gradeable, meaning each can be checked on its own.

Compare "a good report" with "a CSV with a numeric `price` column per SKU". The second names a format, a column, a data type and what must be covered, all of which can be verified. Break your report down in the same manner: one criterion for the file format, one for each required field or part. Treat the first version as a starter rubric that you tune.